**Sent reminders are ordinary history**

A per-turn reminder, once it has gone out in a Claude API request, has the same status as any other earlier content. Three operations on it count as edits under preserved thinking: deleting it, rewording it, and regenerating it from the application's current state. Preserved thinking, on models including Claude Fable 5.2 and Opus 5.5+, ties each `thinking` block to the messages before it, so any such edit invalidates the blocks that follow. Their reasoning is lost (`drop_block`) or the request fails (`error`).